Lucía gave her Claude API agent a place to keep notes between runs, yet the second session reopened nearly every patent filing the first one had read. When she looked at the saved file, it held three vague lines.

The memory tool (`memory_20250818`), which stores an agent's notes in a persistent `/memories` directory, is only as useful as the agent's judgment about what to write. Comprehensive notes let a later session skip source documents. Sparse or poorly organized notes send it back to re-reading them. In the Claude Cookbook context engineering tutorial (March 20, 2026), the first session saved a notes file of about 2,999 tokens, and the follow-up skipped the four documents it covered.

Lucía can steer the writing in her system prompt, for example "save comparative findings and key figures, not raw document contents", and ask the agent to keep its memory folder up-to-date, coherent and organized.